**Skills in Anthropic's Legal Productivity Plugin**

The Legal Productivity Plugin, Anthropic's plugin for in-house legal teams in the anthropics/knowledge-work-plugins repository, includes six skills. They are named as follows:

- `contract-review`
- `nda-triage`
- `compliance`
- `canned-responses`
- `legal-risk-assessment`
- `meeting-briefing`

Each one is defined in its own `SKILL.md` file inside the plugin's `skills/` directory.